# Questions and answers: spending and evidence in the single-agent-loop skill

*These answers describe the instructions that the single-agent-loop skill, from Anthropic's single-agent-loop-kit repository, gives Claude while it consolidates subagents.*

**What does Claude say before a paid eval run?**
It states the size, counted as tasks times reps, and a token estimate. It explains what the estimate rests on and how far to trust it. The figure comes from a run already measured:

```text
scripts/estimate.py <flow dir> <measured variant> --reps N
```

After the run, `--actual <variant>` places the estimate next to what was used, and Claude shows that.

**Will Claude quote a price?**
Only if the person provides their prices. Claude also points out that the estimate omits its own usage while reading and editing, which the skill cannot measure.

**Where do the before-and-after numbers come from?**
From `scripts/compare.py <flow dir> <before> <after>`, which covers task completion, latency, model calls, tokens and cost, lists tasks with changed writes or routes, and says whether the change holds. The flow dir has a subfolder per variant and defaults to `.claude/hillclimb/<name>/` unless results live elsewhere.

**How firm is a verdict after extra reps?**
Claude compares the two rerun variants and reports each task across all reps on each side, counting the first run. It then checks in with keep, fix or revert and says how many reps support the answer, because extra reps make a small effect less likely without ruling it out.

**What backs a verdict in general?**
A file and line, or a number from the traces. Inferences are labelled as such.

**Does the team have to adopt new tooling or hand over every agent?**
No. Claude uses the team's evals, runner and idioms and adds no framework. Agents run by another company or behind another team's endpoint are flagged, not edited.